**Resumable upload in the Google Drive API v3**

A resumable upload has three steps, per the google-drive-api skill in Anthropic's claude-tag-plugins repository:

1. Send `POST ?uploadType=resumable` with the metadata JSON and the `X-Upload-Content-Type` and `X-Upload-Content-Length` headers. The response's `Location` header is the session URI, the address that receives the content.
2. `PUT` the content to that URI, either in one go or in chunks that are multiples of 256 KiB, using `Content-Range`.
3. If the transfer is interrupted, query progress with a `PUT` carrying the header below, then resume.

```
Content-Range: bytes */<total>
```